Six Zoom product areas typically share one pair of credentials, according to the Zoom plugin's environment variables hub in the anthropics/knowledge-work-plugins repository: OAuth, the REST API, Team Chat, WebSockets, the Contact Center APIs, and RTMS when it runs in OAuth mode. To get the pair, a developer opens Zoom Marketplace, selects the app and looks under App Credentials. The hub, which maps common `.env` keys across Zoom products, names the two variables `ZOOM_CLIENT_ID` and `ZOOM_CLIENT_SECRET`.